Three pieces had to appear together for Claude Opus 4.7 to generate output tokens significantly faster, beginning May 12, 2026. The request set `model: "claude-opus-4-7"`, set `speed: "fast"`, and carried the beta header `fast-mode-2026-02-01`. The extra speed came at premium pricing, and the terms matched those of the Claude Opus 4.6 version in price, rate limits, and waitlist access. This research preview is called fast mode.